**Looking for the cap in the wrong place**

Noor, a contractor at a logistics firm, connects Claude Code through the firm's Claude apps gateway. After a blocked request she searched her claude.ai usage settings for a number to raise. Her message was in lowercase:

```text
spend limit reached · resets Nov 30, 4pm (America/Los_Angeles)
```

Two similar Claude Code errors have different owners. `You've hit your monthly spend limit` concerns usage credits that reached a spend limit on a plan with included usage. Lowercase `spend limit reached`, seen while connected through a Claude apps gateway, is a cap that the gateway operator set.

Noor's message gives a reset time, so she can wait until then. She should ask the gateway operator to raise the cap if no reset time or date appears, if she's still blocked afterward, or if she hits it routinely.